`SameSite=Strict` on your main session cookie is compatible with Sign in with Claude, the Claude Platform beta. The sign-in values (`state`, `nonce` and the PKCE code verifier) can be tied to the browser by a second, dedicated cookie. Give that one `SameSite=Lax`, because it has to arrive with the redirect that `auth.claude.com` sends back to your app.